# Lessons for nonprofits deploying AI, from the team behind Ask Aya

The National Domestic Workers Alliance (NDWA) built Ask Aya, an AI support tool for nannies, cleaners, and home care workers, on Claude. When Anthropic asked what nonprofits deploying AI underestimate, NDWA's senior director of product, Laura Liibbe, answered from that experience. Her points can be read as working steps.

1. **Expect the work to be harder than it looks.** Liibbe said scaling impact work can look easy, "like you just use AI to solve the problem." Much harder, in her view, is building a durable digital product that is embedded in an organization, connected to the rest of a human-centered ecosystem, and verifiably providing accurate and helpful information.

2. **Plan for more than software.** She called the effort a deep process that involves human capacity, subject matter expertise, trust, and building in real internal processes.

3. **Put evaluation at the center.** Making a platform verifiably trustworthy takes a great deal of work, Liibbe said. Evaluating an AI platform's quality "can feel like an afterthought, and it needs to be central."

4. **Work out the limits with the people served.** Guardrails, the limits on what the tool will answer, are among the biggest topics NDWA's product side takes up with its worker council. The discussion separates what Ask Aya can address with really solid information from what needs a human.

Other groups had shown interest in NDWA's approach. Alistair Stephenson, NDWA's Chief Strategy and Impact Officer, said in the same interview that other industries and workforce communities were already asking NDWA to help replicate the model for their workers. He said Ask Aya was increasingly recognized as a pilot for what is possible when AI is built to serve working people.